**Design note: dividing responsibility when adding MCP Apps support to a host**

*Context.* Our team is adding support for MCP Apps, the official extension for interactive user interfaces over the Model Context Protocol (MCP), to our host product. This note records which decisions are ours and which come from the MCP Apps Working Group.

*Ours.* Hosts control their own user experience and visual design, so those choices stay with our designers.

*Standardized by the group.* The Working Group sets the interoperability and security contract. Its security model spans the threat model, sandboxing, security policy, permissions, and the auditability of actions that a UI initiates. The Security IG is a related group on sandboxing, permissions, and review of those actions.

*Neither ours nor the group's.* Third-party apps built on the extension stay the responsibility of the people who wrote them.

*Starting material.* The group maintains the SDK `@modelcontextprotocol/ext-apps`, plus a reference host, example servers, and host integration examples. Its documentation work includes host integration guidance and API references, along with authoring guidance, starter resources, and examples.

*Conformance.* The group defines conformance requirements for hosts as well as for apps, so our host is subject to them. Compatibility tests and app validation are also part of the group's conformance work.

*Rendering.* Content types and rendering targets are in the group's scope. That area includes methodologies like generative UI and interoperability with the external protocols A2UI and AG-UI, so our feedback on those topics should go to the group.